**When did control over thinking display go GA in Python?**

Developers who want a generally available (GA) setting for the display of thinking in Anthropic's Python SDK got it on 2026-03-16. On that date release 0.85.0 moved the thinking display setting, listed as thinking-display-setting, to general availability. It was an API feature of the release. Versions of the library numbered 0.84.0 or lower were published before that change took place.